The Get Service Account Workspace Member endpoint of the Claude API, which reads a service account's membership in a workspace, authenticates with an OAuth access token that has the `org:admin` scope. That token can come from either of two places: the command below, or a workload identity federation (WIF) rule.

```bash
ant auth login --scope org:admin
```

An Admin API key is not a substitute for the token, because the endpoint does not accept one.